# How to add tab support to a TypeScript browser driver

Suppose your TypeScript driver for Claude's browser use tool, a subclass of the SDK's beta `BetaAbstractBrowserToolset20260801`, handles a single page and now needs several tabs. A member is a browser action you override in that class.

1. **Add the four tab members as methods.** Write `new_tab`, `switch_tab`, `list_tabs` and `close_tab` with method syntax. Arrow-function fields don't suit, because the SDK discovers members on the class prototype. While in the file, confirm the typing action is named `type_`, the TypeScript spelling of the `type` member.

2. **Return the expected shape.** Give back a tab entry from `new_tab` and from `switch_tab`, a list of tab entries from `list_tabs`, and nothing from `close_tab`.

3. **Put the effort into `browserState`.** After any of these four members, Claude reads the `browser_state` block and nothing else, so the state report is its view of what happened. The SDK invokes `browserState` (`_browser_state` in Python) after each call that returns a result, refused and failed ones too. Include every open tab, and list newly opened tabs in `state_changes`, alongside download events, blocked navigations and dismissed native dialogs since the last report.

4. **Keep one tab active.** A report with open tabs must mark exactly one as active. When `close_tab` removes the active tab and others remain, choose a successor before reporting.

5. **Honor `tab_id` everywhere.** Any member whose input takes a `tab_id` has to operate on the tab that ID names. Go back through members written for the single-page version and replace references to a fixed page with a lookup by ID.